**Q: I'm new to building MCP servers. Once my elicitation request gets a response, what is my server supposed to do with it?**

Branch on the `action` field. Elicitation lets a Model Context Protocol (MCP) server ask the user for information through the client, and under the 2026-07-28 specification the server should handle each of the three possible actions appropriately:

- `"accept"`: process the submitted data.
- `"decline"`: treat it as an explicit refusal, for example by offering alternatives.
- `"cancel"`: treat it as a dismissal, for example by prompting again later.

Suppose your server asks for a GitHub username in form mode. On accept, it reads the name from `content`. On decline, it could propose another way to proceed. On cancel, the user made no choice, so asking again later is reasonable.